**How can I see which token Secret my MCP tunnel pods actually use?** *I changed `tunnel.connectTokenSecret` after a leak on our Claude Enterprise Helm install, and I'd like proof before cleaning up.*

Ask the gateway pods which Secret feeds their `TUNNEL_TOKEN` variable:

```bash
kubectl -n mcp-tunnel get pods -l app.kubernetes.io/instance=mcp-tunnel,app.kubernetes.io/component=gateway \
  -o jsonpath='{..env[?(@.name=="TUNNEL_TOKEN")].valueFrom.secretKeyRef.name}'
```

The output names the connect token Secret that each pod reads. Go ahead with cleanup only if it shows the new name and no other. At that point, delete the old Secret, the one whose name was in `tunnel.connectTokenSecret` before the switch. Leave the Secret called `mcp-tunnel` in place. For an install with a different name, substitute that name for `mcp-tunnel` throughout.